**For one shared test suite, I want Claude models whose classifier refusals are listed no matter which cloud the tests hit. Do any qualify?**

Four do: Claude Haiku 5.5, Claude Sonnet 5.5, Claude Opus 5 and Claude Opus 5.5. Each is on the Messages API list for Amazon Bedrock, Amazon Bedrock (bedrock-runtime), Claude Platform on AWS, Claude Models on Google Cloud and Microsoft Foundry under both hostings. Your tests should look for `stop_reason` equal to `refusal` on an HTTP 200 response, which is how a safety classifier's decline arrives. If the suite also exercises fallback to another model, treat Claude Haiku 5.5 separately: only client-side fallback and your own retry work for it, and its refusals have no fallback credit.